After settling on one model version per family for her insurance software team, Helen keeps getting the same message from new hires: the list of models in Claude Code shows older entries, and they don't know which to choose. She has been answering with a note on the team wiki.

Her team runs Claude Code on Amazon Bedrock, and the list is the `/model` picker. Helen has already done the first step, pinning, which means setting the `ANTHROPIC_DEFAULT_*_MODEL` environment variables to specific Amazon Bedrock model IDs:

```bash
export ANTHROPIC_DEFAULT_OPUS_MODEL='us.anthropic.claude-opus-4-8'
export ANTHROPIC_DEFAULT_SONNET_MODEL='us.anthropic.claude-sonnet-4-6'
```

Once versions are pinned, Claude Code also lets her hide older versions from the `/model` picker. Hiding is an optional follow-up to pinning, and it addresses the clutter that her wiki note was trying to explain away.